A developer building a recipe publishing tool is documenting what happens to the data in each kind of request her app sends to Claude. She has reached the uploaded formatting workflow that turns recipes into printable documents and needs to know whether it is stored.

That workflow is an Agent Skill, a package of instructions, metadata and optional resources that Claude uses when relevant. Agent Skills are not eligible for zero data retention (ZDR), so ZDR arrangements do not cover them. Skill definitions and execution data are retained according to Anthropic's standard data retention policy. Two kinds of traffic fall under this: calls to `/v1/skills`, and `/v1/messages` requests that use `skills`. Her notes should list both as standard retention, including the ordinary-looking message requests that have a Skill attached.